Product demo features, voices, feedback and documentation all show up in the tool names of one Claude Marketplace plugin for go-to-market teams. The matching tools are `list_product_demo_features`, `list_voices`, `submit_feedback` and `searchDocumentation`. Alongside them are `analyze`, `askQuestion` and `getPage`, which brings this group to seven of the plugin's 21 tools. The plugin that includes them is Spara.